Five levels, numbered 0 through 4, make up the ladder that Anthropic suggests for teams adopting Claude Cowork. A team climbs it step by step, since every rung rests on the one beneath, and no one is expected to leap directly to the highest level. Anthropic calls this ladder a maturity model and presents it in its guide "Deploying Claude across your organization."